**Can I grab the media stream right after `init` in the Zoom Video SDK for Web, so it's ready before I join?**

No, that order is wrong. `getMediaStream()` on the `VideoClient` returns the `Stream` object, which is where the SDK's media operations live, and the API reference in the Zoom plugin for Claude flags it with the note "Get media stream (AFTER join!)". Initializing the SDK is not enough; the session has to be joined first, and only then should you fetch the stream.

```typescript
const client = ZoomVideo.createClient();
await client.init(language, dependentAssets);
await client.join(topic, token, userName);
const stream = client.getMediaStream(); // after join
```